Identity sources for Workload Identity Federation (WIF) on the Claude API include SPIFFE, Okta and self-managed Kubernetes clusters. Each contributes its own kind of identity:

- **SPIFFE:** JWT-SVIDs (signed JWTs naming a workload's SPIFFE ID) from SPIRE or any other implementation that emits OIDC-compatible JWT-SVIDs.
- **Okta:** service application identities.
- **Self-managed Kubernetes:** projected service account tokens.

In every case the workload authenticates with a short-lived identity token that your own provider issued.